**Q: Eight rounds, three edits kept. For the changes list in my `/claude-api hillclimb` report, do I describe all eight?**

That list covers the three. It names the changes actually applied to your Claude app's codebase now that the loop has ended. The other rounds still show up as rows in the per-round table.

Give each applied change its one-sentence "why", taken from the `change.md` written for it during the loop, along with a `[REQUIRED]` tag (fixes something broken) or a `[TUNE]` tag (a declinable judgment call that raised the score). Be specific about why the change helps. The report is what lets the owner trust the diff enough to merge it, and a line like "reworded the system prompt" is not enough to earn that.